Someone who keeps mail in several Gmail inboxes, or appointments on several Google calendars, can have Claude search every inbox or look for a time that suits all the calendars without leaving one chat. This works because Claude now accepts more than one connected account for Gmail, Google Calendar, or Google Drive. Free, Pro, and Max subscribers have access to these multiple Google accounts, which Anthropic labels a beta.